**A validation warning after turning three keys off**

A validation warning appears in Claude Desktop on third-party (3P) when an admin's configuration leaves three keys off together, provided `desktopHome` is unset and Unified Claude (the combined chat and task experience) is also off. The keys are `chatTabEnabled`, `isClaudeCodeForDesktopEnabled` and `coworkTabEnabled`. Along with warning, the app declines to honor one of those values: the `false` it ignores is the one in `coworkTabEnabled`.